The `service_tier` parameter of the Claude Messages API controls which service tiers a request may use. For an organization with an existing Priority Tier commitment (reserved, prioritized capacity that is no longer sold), requests use Priority Tier by default. Setting `service_tier` to `"standard_only"` restricts the request to standard capacity. With the Python SDK:

```python
import anthropic

client = anthropic.Anthropic()

message = client.messages.create(
    model="claude-opus-4-8",
    max_tokens=1024,
    messages=[{"role": "user", "content": "Hello, Claude!"}],
    service_tier="standard_only",
)
print(message.usage.service_tier)
```

The last line prints the tier assigned to the request.